`InstructionsLoaded` is a Claude Code hook, one of the shell commands that run at fixed lifecycle events. You can use it to log which `CLAUDE.md` and rules files are loaded, when they load, and why. That record helps with debugging path-specific rules, which load when Claude works with matching files, and lazy-loaded files in subdirectories, which load on demand.